`MediaType` and `Type` on `Base64PdfSource` need no assignment in the Claude C# SDK: the class sets them to `"application/pdf"` and `"base64"` automatically. Code provides the encoded PDF in `Data`, wraps the source in a `DocumentBlockParam`, and places that block next to a text instruction in a `List<ContentBlockParam>`.

```csharp
new UserMessageParam {
    Content = new List<ContentBlockParam> {
        new DocumentBlockParam { Source = new Base64PdfSource { Data = base64String } },
        new TextBlockParam { Text = "Summarize this PDF" },
    },
}
```